Every request from a wedding seating planner began failing with a 400 on the day its Java service switched from Claude Sonnet 4.6 to a Sonnet 5 model. The prompt was unchanged, and so was the line that caps how many tokens Claude may spend on reasoning.

That cap is the cause. In the Claude API Java SDK it is the fixed thinking budget, `ThinkingConfigEnabled.builder().budgetTokens(N)`. On Opus 4.6 and Sonnet 4.6 it is deprecated. On Fable and Mythos 5, 5.1 and 5.2, on Opus 4.7 and later, and on Sonnet 5 and later it is removed, and sending it returns a 400.

All of these models use adaptive thinking instead, where Claude decides when and how much to think:

```java
// Before: 400 on Sonnet 5+
.thinking(ThinkingConfigEnabled.builder().budgetTokens(4000).build())

// After
.thinking(ThinkingConfigAdaptive.builder().build())
```